**The don't-split case**

The don't-split case in eval hill-climbing, the loop of changing a Claude-powered app and re-scoring it, covers two situations: a small set, and a cross-case metric such as pairwise ordering, ranking, or anything else that fragments inside a slice. No train/test division is made in either one. Every round scores the whole set, reps (repeated runs per prompt) bring the noise down, and the analyzer proposing changes reads a few targeted failure transcripts instead of a fixed slice.